Multiple-server support in the beta MCP connector means that a single Claude Messages API request can connect to several Model Context Protocol (MCP) servers at once. Each server has its own entry in the `mcp_servers` array with a unique `name`, and each name is referenced by exactly one `mcp_toolset` in the `tools` array of that request.